**User text that arrives during an unfinished server call**

A user may type something while an async tools conversation on the Claude Messages API still has a server tool call, an MCP connector call, or a run of Claude's code in an unfinished state. Store that text and send it only once a response comes back with all of them finished. Until then, the `user` message is limited to `tool_result` blocks.